Quiz night at a pub chain depends on a cURL job that asks `claude-fable-5-2` for history rounds. When safety classifiers decline a request (HTTP 200 with `stop_reason: "refusal"`), the round stays blank. The developer wants a backup model without rewriting the command.

Refusal fallbacks fit: the Claude Messages API re-runs the declined request on a fallback model inside the same call. They are an opt-in beta feature, so one `anthropic-beta` line joins the usual three headers:

```bash
curl https://api.anthropic.com/v1/messages \
  -H "Content-Type: application/json" \
  -H "x-api-key: $ANTHROPIC_API_KEY" \
  -H "anthropic-version: 2026-10-21" \
  -H "anthropic-beta: server-side-fallback-2026-07-01" \
  -d '{
    "model": "claude-fable-5-2",
    "max_tokens": 16000,
    "fallbacks": [{"model": "claude-opus-4-8"}],
    "messages": [{"role": "user", "content": "Write ten quiz questions on naval battles."}]
  }'
```

The fallback model can itself refuse, so the job still checks `stop_reason`. The Batches API rejects `fallbacks`, and Amazon Bedrock, Vertex AI and Microsoft Foundry don't offer it.